**Is there a total count or a "previous page" token when paging local sessions in the Compliance API?**

There is no way to page backward, and the response has no `has_more` field. On `GET /v1/compliance/apps/sessions/local`, which lists sessions run on Claude Enterprise users' machines, you move forward by sending each response's `next_page` value as the `page` query parameter and stop once `next_page` is `null`. Complete the walk within 24 hours of starting. An older cursor still works, but it is re-evaluated against the current retention boundary, so sessions whose oldest retained activity is about to age out can be skipped.

```bash
curl --fail-with-body -sS -G \
  "https://api.anthropic.com/v1/compliance/apps/sessions/local" \
  -H "x-api-key: $ANTHROPIC_COMPLIANCE_ACCESS_KEY" \
  -H "anthropic-version: 2026-10-21" \
  --data-urlencode "page=page_AAEfQx7mPdLkq9Rt2VwHbZk"
```